**Monitor watches that expire silently (Claude Code 2.1.326)**

Monitor, the Claude Code feature that runs a command as a watch for events, was improved in version 2.1.326, dated November 16, 2026. The change applied when two conditions held together: the watch expired with no events, and its command had written to stderr. Claude was then told that this had happened and which file contained the output.